# Design Note: Why Our Claude Social Video Agent Inspects Its Own Work

**Context.** We are building an agent on Claude that creates videos and posts them to social media. This note explains why the design includes inspection as well as generation.

**The constraint.** Claude operates blindly unless it can observe the environment around it. It can call a tool, but understanding what the call achieved requires seeing the result. The practice of giving Claude that view is known as environment inspection, and it is crucial to building an AI agent that works effectively.

**Why it weighs heavily here.** Inspection is especially valuable in complex workflows, and ours has several stages. We treat each responsibility as a question Claude must be able to answer from something it has observed:

1. *Generation.* Has the video content been produced by the tools the agent uses?
2. *Quality and timing.* Is the output good enough, and is its timing right?
3. *Alignment.* Do the audio and visual elements line up correctly?
4. *Posting.* Did the video actually get posted to the social platforms?

An agent that only generated and uploaded would leave the second, third and fourth questions unanswered.

**Expected benefits.** With inspection built in, Claude is better placed to catch errors early and to ensure that the finished video meets expectations. The system as a whole becomes more reliable and able to correct itself, and an unexpected result is something it can handle gracefully.

**Decision.** Verifying quality and timing, checking audio-visual alignment and confirming the post are planned as parts of the agent's job alongside generating the video.